FreshTrak, Mid-Ohio Food Collective's pantry software, has to accommodate different eligibility logic, reporting formats and consent language in every state that adopts it. When Claude implements those rules, the Food Collective's engineers and local program staff still own the content expertise and the relationships with state agencies. According to Anthropic's case study, they interpret each requirement, review every rule Claude implements against the state's guidance, and sign off before anything ships.